A build engineer scripted her Claude Code plugin's tests to emit machine-readable results. On the first run against a freshly cloned folder, `claude plugin eval` stopped with "is not a trusted plugin directory, and this run cannot stop to ask you about it".

The `claude plugin eval` command runs a plugin against test cases and scores them. This error appears on the first run against a directory that Claude Code doesn't trust yet, when it can't ask: stdin or stdout isn't a terminal, or `--json` was passed.

There are two fixes. She can run the command once in a terminal and answer the prompt:

```bash
claude plugin eval ./plugins/formatter
```

Alternatively, she can pass `--trust-plugin`, provided that she trusts the plugin's code and its suite:

```bash
claude plugin eval ./plugins/formatter --json --trust-plugin
```

Her team wrote both the plugin and the cases, so the flag fits her script.